`inferenceVertexOAuthClientSecret` is a string key in Claude Desktop on 3P, named "Google OAuth client secret" in the app and available since version 1.2581.0. It holds the secret of the Desktop-app OAuth client whose ID is set in `inferenceVertexOAuthClientId`, the key that enables Sign in with Google. Google does not treat secrets of this kind as confidential, so the Admin Console is able to set this key.